Setting up a fresh laptop, Marcus wants automated pull request reviews working on his startup's project by the afternoon. The project has no written coding guidelines yet, and he is unsure whether that blocks him.

Anthropic's Code Review Plugin has two firm requirements and one optional item. It needs a Git repository with GitHub integration, and it needs the GitHub CLI, the `gh` command, both installed and authenticated. On macOS the setup commands are:

```bash
brew install gh
gh auth login
```

CLAUDE.md files, which hold a repository's guidelines, are optional but recommended for guideline checking. Marcus can therefore run `/code-review` without writing one first. Adding one later gives the plugin something to check against, since two of its 4 review agents audit changes for CLAUDE.md compliance.